A mid-career developer wonders what her job looks like if machines write most of the code, and how quickly that could happen at a real company.

Dust, the AI agent platform startup, gives one account in Anthropic's case study. AI-written code at Dust rose from roughly 30% in early 2025 to between 60% and 90% at the time of the case study, depending on the engineer. The transition happened in weeks instead of months, with Claude Code among the tools driving it. "The role of an engineer at Dust is evolving from writing code to directing, reviewing, and orchestrating AI-generated output," said co-founder and CTO Stanislas Polu. He added, "We're still figuring out what it means to be a great engineer in this paradigm."